The `/seo-audit` skill in Anthropic's marketing plugin tells Claude to offer five follow-ups after presenting an audit. Claude asks whether the user would like it to draft content briefs for the top keyword opportunities, create optimized title tags and meta descriptions for key pages, build a content calendar based on the gap analysis, dive deeper into any specific section of the audit, or run the same analysis for a different competitor or domain.